An 80% reduction in research time was Anthropic's description of what Inference team members without machine learning backgrounds gained by asking Claude to explain model-specific functions: an hour of Google searching shrank to 10-20 minutes. Unfamiliar languages such as Rust were handled in a similar way, with the team describing the desired test and Claude writing the logic in the native language of the codebase. Both examples come from "How Anthropic teams use Claude Code", published July 24, 2025.